**Worked example: a federation rule and its workspaces in the Anthropic TypeScript SDK**

An administrator's script has to create a federation rule, attach a workspace to it, detach that workspace later, and archive the rule. Federation is a beta feature found at `client.beta.organization.federation`. Of its two resources, `issuers` maps to `/v1/organizations/federation_issuers` and `rules` maps to `/v1/organizations/federation_rules`. This job needs only `rules`.

In the script, `client` is an SDK client and the variables ending in `Params` are parameters objects.

```ts
const rules = client.beta.organization.federation.rules;

await rules.create(createParams);                        // BetaFederationRule
await rules.workspaces.add(federationRuleID, addParams); // BetaFederationRuleWorkspace
await rules.workspaces.list(federationRuleID, listParams);
await rules.workspaces.remove(workspaceID, removeParams);
await rules.archive(federationRuleID, archiveParams);    // BetaFederationRule
```

Line by line, the script first sends `POST /v1/organizations/federation_rules`. The `add` call POSTs to `/v1/organizations/federation_rules/{federation_rule_id}/workspaces`, and the `list` call reads that path with a GET and returns a `BetaFederationRuleWorkspacesPageCursor`. Both of them lead with the rule ID.

The fourth call leads with the workspace ID instead. It sends `DELETE /v1/organizations/federation_rules/{federation_rule_id}/workspaces/{workspace_id}` and returns a `WorkspaceRemoveResponse`. The last call POSTs to `/v1/organizations/federation_rules/{federation_rule_id}/archive`.

Three more methods would cover later additions to the script. `rules.retrieve(federationRuleID, { ...params })` fetches one rule with a GET on `/v1/organizations/federation_rules/{federation_rule_id}`, and `rules.update(federationRuleID, { ...params })` POSTs to that path. Each returns a `BetaFederationRule`. `rules.list({ ...params })` sends `GET /v1/organizations/federation_rules` and returns a `BetaFederationRulesPageCursor`.